**Q: I'm moving our Claude Enterprise MCP tunnel to a new certificate option. I assumed the new install would sit idle as a standby until I delete the old one. Is that right?**

No, the second install is live once it connects. Changing an MCP tunnel's certificate option means running a replacement install beside the original for a while, and during the time that both are connected, either one can receive any request. Plan on the new install handling real traffic before you remove the old one.

The overlap also affects capacity, because both installs count toward the tunnel limits. Add up the tunnel clients (pods and hosts) across all installs and keep the total at three or fewer, or one can be refused.